# Configuring the MCP tunnel proxy on Claude Platform

MCP tunnels on Claude Platform are in research preview. One of their components, the MCP tunnel proxy, receives requests and passes them to upstream MCP servers. Where its settings come from depends on the deployment method. Under Compose, the proxy reads `/etc/mcp-gateway/config.yaml`. Under Helm, it reads the rendered ConfigMap, which is populated from `gateway.config.*`.

Four fields are always required: `listen_addr` is the address and port to listen on, `tls.cert_file` and `tls.key_file` are the paths to the server TLS certificate and its private key, and `routes` says where requests go. The values below are illustrative:

```yaml
listen_addr: "0.0.0.0:8443"
tunnel_domain: "tunnel.example.com"
tls:
  cert_file: /certs/server.crt
  key_file: /certs/server.key
routes:
  wiki: "http://10.0.0.12:8080"
log_level: info
shutdown_timeout: 30s
```

The last two lines restate defaults and could be dropped. `log_level` accepts `debug`, `info`, `warn` or `error` and falls back to `info`. `shutdown_timeout` controls how long a graceful shutdown waits for in-flight requests, and it is `30s` unless changed.

`routes` is a flat string map (`map[string]string`) rather than a list. Each key is a subdomain or a full hostname, and each value is an upstream URL. When a request arrives, the proxy first tries the incoming hostname as an exact key. Failing that, it removes the `tunnel_domain` suffix and matches the subdomain that remains.

That second step is why the example sets `tunnel_domain`, the base domain assigned to the tunnel. A bare key such as `wiki` works only when the field is set. With `tunnel_domain` empty, every key in `routes` has to be an exact full hostname.